SEP-2596 (created 2026-04-17, Final) lists four changes that land in the draft Model Context Protocol (MCP) specification when a deprecation is scheduled, that is, when its deprecation SEP reaches Final. The feature's entry in `schema.ts` gains a `@deprecated` JSDoc tag citing the deprecation SEP and the revision in which the deprecation takes effect. Its specification prose gains a notice with the same information. That revision's `changelog.mdx` gains an entry under a "Deprecated" heading. The feature is also added to the deprecated registry, the page listing all Deprecated features.